`/legal-builder-hub:auto-updater` is the update check of the legal-builder-hub plugin, which Anthropic publishes in the GitHub repository anthropics/claude-for-legal. The command shows which of the user's installed skills have newer versions in their source registry. The plugin's cold-start interview lists it under "Check for updates" when showing a new user what the plugin can do.

```
/legal-builder-hub:auto-updater
```